Hana maintains automation for a data team on Claude Desktop on 3P. A plugin has an `mcp_tool` hook, a hook that calls an MCP tool, and she wants to know which lock in `orgPluginSettings` (since version 1.8089.0) would stop it.

The answer depends on the server and the session:

- `blocked` stops the hook's call to a server that the app serves itself, such as most servers in the org-plugins folder.
- `ask` or no entry can stop the call in SSH sessions. In local sessions, neither stops it on any plugin server.
- No `permission` value stops a hook's call to an SSH host's server or to a plugin server that Claude Code runs.

For an app-served server, Hana writes `"permission": "blocked"`. There is a side effect to weigh: what a stopped hook guards can still run. If her hook checks an action beforehand, stopping the hook does not stop that action.